**Should an MCP client stop advertising an extension after it joins the core spec?**

A Model Context Protocol (MCP) client that works with both old and new protocol revisions should leave the extension's identifier in its advertised capabilities, even after the feature has become core. The reason is that promotion applies only from the revision that introduced it, revision R, onward. On anything older than R, the feature remains an extension, and the rules that govern it come from the extension's final revision.